The owner of a small pet-supply brand has found someone to film a casual review of a dog leash. She needs a document that tells this person what to deliver, what to say and how to shoot it.

That document is a creator production brief, and `ugc-creator-brief` prepares one. The skill is in UGC Video Ads Skills - Automations.app, a plugin in the Claude marketplace for user-generated content (UGC) video ads. Per the listing, the brief includes:

- deliverables
- proof
- talking points
- filming instructions
- review
- usage rights

The listing adds a boundary: the skill prepares the brief "without contacting or booking creators." The owner still reaches out to the creator, arranges the booking and sends the brief herself. The plugin as a whole is instruction-only, with no built-in publishing, recording or media generation.